**Cleanup ticket review: four proposed Console changes**

An administrator tidying a Claude organization filed the list below. The organization runs a production OAuth app with Linked billing, the Claude Platform beta through which customers pay for a product's Claude usage from their own organizations, and customers are already linked.

**1. Archive a workspace that looks idle. Rejected.** It is the app's default workspace, where requests using customers' own OAuth access tokens run. Archiving it revokes every OAuth token running there, and there is no way to reverse it.

**2. Archive the app's operator service account and select a newly named one. Rejected.** The operator is the non-human account that bills linked customers. Archiving it stops all billing as the app. Even without the archive, changing the operator stops customers' OAuth tokens from billing.

**3. Remove `org:billing_attribution` from the app's Permissions tab. Held.** This scope is deprecated, and some apps still list it alongside `billing:attribution`. Its removal can't be undone, so it should be handled as its own deliberate change and kept out of a bulk cleanup.

**4. Add `org:admin` to the operator's federation rule "to be safe." Rejected.** The federation rule is what lets the back end call the Claude API as the service account. Its default scope, `workspace:developer`, is what the back end needs for creating user profiles, checking link status, and unlinking customers. `org:admin` would extend the account across the whole Admin API, so the rule keeps its default.

Items 1 and 3 are irreversible. Item 2 interrupts some or all billing, depending on whether the account is replaced or archived.